Two logs from the same gardening-advice bot refuse to match. One was captured live from the Claude Managed Agents stream; the other was fetched afterwards with `GET /v1/sessions/{id}/events`. The live capture has many extra rows typed `event_start` and `event_delta`, and the developer's test flags them as malformed because they contain no dot.

Both oddities are expected. Managed Agents event types follow a `{domain}.{action}` convention, as in `agent.message` or `session.status_idle`, and these two types are its single exception. They belong to live previews, the opt-in feature that delivers assistant text incrementally during generation. They are also stream-only and never show up in the polled event list.

The fix has two parts: allow those two names in the format check, and drop them from the live log before comparing it with the history. The buffered `agent.message` holds the finished text.